The IAM principal whose AWS credentials produce a temporary bearer token for Claude Platform on AWS is the one that needs the permissions. It must have everything a SigV4-signing principal has, two STS actions included (`sts:GetWebIdentityToken` and `sts:TagGetWebIdentityToken`), and also `aws-external-anthropic:CallWithBearerToken`. Those credentials are read through the standard provider chain by an AWS token-generator library, available in Java, JavaScript and Python. The library's output is time-limited, travels as `Authorization: Bearer <token>`, and is known as a short-term API key.